# Three things with separate lifecycles: the batch, the turn and the token

Resumable Messages (beta) on the Claude API lets Claude stop partway through a turn and pick it up later. Combined with the Message Batches API, it involves three objects that begin and end at different moments.

**The batch** never pauses. It ends and delivers its results, whatever state the individual turns are in.

**The turn** belongs to one request that enabled the feature. That request can pause before Claude finishes, and the developer continues it in a later batch. One turn may therefore span several batches: read the results, send the token in a new batch, and repeat until the turn ends.

A paused request is reported as a `succeeded` result, so the result type alone doesn't show that the work is complete. The signal is inside the message. When `stop_details` contains `resumption` and its `type` is `available`, the request paused, and the `token` field holds the resumption token.

**The token** lives for 24 hours, measured from the moment its own response completes. The end of the batch doesn't start that clock. A response that completed early in a long batch may leave a token that expires shortly after the batch ends, so the follow-up batch should go out as soon as the results are in hand. The token has to be valid only when the new batch is created.

Refusals sit outside this cycle. A refusal in a batch comes with no resumption token. A refusal on `/v1/messages` can return an `available_on_other_model` token for a retry on another model, but a batch doesn't accept it. That token goes to `/v1/messages`.